How many searches did a given request run? An application that logs activity for Claude's web search tool can read the answer from the Messages API response, next to the token counts. Those counts can include `input_tokens`, `output_tokens`, `cache_read_input_tokens` and `cache_creation_input_tokens`, while the search count is nested one level deeper:

```json
"usage": {
  "input_tokens": 6039,
  "output_tokens": 931,
  "server_tool_use": {
    "web_search_requests": 1
  }
}
```

This example shows a response with a single search. The full path to log is `usage.server_tool_use.web_search_requests`.